**How many failed attempts on one stubborn group of eval cases before I should suspect the scoring instead of my content?**

Three. While hill-climbing a Claude-powered app on an eval, if one failure bucket (a group of failures with a shared cause) resists three rounds of content that looks correct to you, re-read that bucket's rubric before you write round four. A rubric that is subtly wrong for one feature, or a canonical answer that has gone stale, produces exactly this pattern even when the eval passed its checks at the start, and more content won't move it. Should the re-read lead you to change the rubric, re-grade everything, quantify the shift, and decide whether the existing rounds still stand.